**Create**, on the Claude Console's OAuth apps page, opens the form for a new app for signing in with Claude (beta). Fill it in as follows:

* **App name:** what users see when approving a sign-in.
* **What the app can do:** only **Sign in with Claude for individuals**.
* **Authentication mode:** your client type, confidential or public.
* **Redirect URI:** where the browser returns after sign-in.

A checkbox then accepts the Linked Identity Terms, the terms for signing in with Claude, on behalf of your organization.